Oluwaseun's operations bot has a helper that digs through huge server logs. It needs room of its own, yet it never has to ask the user anything. He already calls it through a tool call and assumes there is nothing to decide.

The audit in Anthropic's single-agent-loop-kit still gives it a verdict: `as-tool`. This is for a subagent that should keep its own context and can do its job from one brief, in one bounded call. The main agent calls it like any other tool, gets a structured result and keeps the conversation.

The verdict holds even when the subagent is already reached through a tool call today. For Oluwaseun's log helper it means that the helper stays, with a structured result and no voice of its own.